Anthropic's claude-tag-troubleshoot plugin, which helps set up and debug @Claude from Claude Code, includes a `config-guide` skill whose best practices call for separate identity profiles for read-only and read/write access. The first profile has read-only GitHub permissions and broad network rules, and it is bound at org scope so that every session can read. The second has write permissions and is bound only to specific agent scopes, meaning the channels where Claude should be allowed to push or merge.